The due-date reminder logic of the gap-surfacer skill, in Anthropic's regulatory-legal plugin (claude-for-legal repository), runs during the status report and the scheduled agent. It covers gaps with status "open" or "in-progress". Under this logic, a gap of type `partial`, `full`, `new-policy` or `none` gets a previewed Slack reminder when it is due within 30 days. A `comment-decision` item gets one when the comment deadline is within 21 days, a tighter figure because the drafting window is shorter. Either reminder requires that none was sent in the last 7 days and that the user confirms the send.